**We've added an `errors.jsonl` file to our Claude eval, but everything in it is just tagged "failed". Which categories should we use, and is the separate file worth it?**

Use three failure classes: harness/serving error, timeout, and served-model mismatch (the model that served the request wasn't the one you asked for). They apply to attempts that never produced scorable output.

The separate file does two jobs. A row in `results.jsonl` occupies a `(case, rep)` slot, meaning one repetition of one test case. A failed attempt written there takes the slot and blocks resume. It also gets scored as a model failure when the plumbing was at fault. With those attempts in the sidecar, the slot stays free and the score covers only real outputs.